Reading a Zoom Doc's content in Markdown format and creating a new file by import are covered by separate scopes in Zoom Docs MCP (Model Context Protocol). The official docs page, as cited by the `zoom-mcp` skill in the Zoom plugin for Claude, shows them as the granular scopes for its documented tools. Reading uses `docs:read:export`, and creating by import uses `docs:write:import`.